**Two steps for closing out a session reliably**

Getting rid of a Claude Managed Agents (beta) session takes two checks in order. The first concerns workflow runs, the background executions of agent-written workflows: all of them should be over, either because you told the agent to stop them or because you waited. A paused run ends by itself only when its lifetime passes. Skipping this check risks a 400 on the archive or delete no matter what status the session shows. The second check is the session's status, and the request should go out when it reads `idle`.